Choir directors share links to sheet music with a rehearsal planning app. A link to a media file fails one way, a thick hymnal PDF fails another way, and the developer is tempted to treat the first failure as a permanent file filter.

The Claude API's web fetch tool supports text, HTML, and PDF. A content type it doesn't support returns `unsupported_content_type`. The supported set can expand without notice, so this error shouldn't be relied on to block other types.

The hymnal hits `content_too_large`, returned when a fetched PDF would make the request exceed the PDF page or size limits. PDFs and images already in the conversation count toward those limits, so removing them can let the fetch succeed. The same code can appear when content that isn't text, HTML, or PDF, such as a ZIP file, doesn't fit in the context window.